**A concise `SKILL.md` entry for PDF text extraction**

In an Agent Skill's `SKILL.md`, instructions for extracting PDF text are too verbose if they begin by explaining what PDF files are, since the agent already knows. A better version goes straight to the tools to use and adds a short Python example:

````markdown
## Extract PDF text

Use pdfplumber for text extraction. For scanned documents, fall back to
pdf2image with pytesseract.

```python
import pdfplumber

with pdfplumber.open("file.pdf") as pdf:
    text = pdf.pages[0].extract_text()
```
````